**Question:** My scheduler computes time windows for `GET /v1/compliance/apps/sessions/local` in the Claude Compliance API. Occasionally a window has zero length or comes out reversed. Which of those get rejected?

**Answer:** A reversed window always does, and a zero-length one usually does. This endpoint lists local sessions, which run on users' machines. When you send a lower bound (`created_at.gte` or `created_at.gt`) together with an upper bound (`created_at.lt` or `created_at.lte`), the upper bound must be after the lower one. Otherwise you get a 400 `invalid_request_error` that names both parameters, such as `created_at.lt must be strictly after created_at.gte.` Equal bounds pass in one pairing only: `created_at.gte` with `created_at.lte`. Reverse that pair and the message is `created_at.lte must be at or after created_at.gte.` Send a later upper bound, or omit one of the two bounds.